Skip it, don't raise: that is the right handling when a Claude Messages API report on thinking blocks contains a label your code has never seen. Three reasons are known today (`prefix_binding_mismatch`, `model_binding_mismatch`, `organization_binding_mismatch`), and the preserved-thinking replay script `drop_block_probe.py` flags any other as `WARN`. Future checks will bring further values for both the entry's `type` and its `reason`. The field concerned is `input_transformations`, which responses include when the request has the beta header `thinking-binding-controls-2026-08-01`.